A QA engineer, Sofia, needs a fake server reply so that her tests can cover removing an item from an agent session without making live calls. She wants the fixture to look like the real thing.

Her application uses the Claude API's beta Delete Session Resource endpoint for Managed Agents, `DELETE /v1/sessions/{session_id}/resources/{resource_id}`. A successful call returns status 200 with a body like this:

```json
{
  "id": "sesrsc_011CZkZBJq5dWxk9fVLNcPht",
  "session_resource_id": "sesrsc_011CZkZBJq5dWxk9fVLNcPht",
  "type": "session_resource_deleted"
}
```

The session resource ID in this example begins with the prefix `sesrsc_`. Sofia copies the body into her fixture and keeps `id` and `session_resource_id` identical, as they always are. Her assertions target `type` and `session_resource_id` rather than `id`, which is deprecated.